# Annotated Request: ZDR-Eligible Web Tools with an Allow List in the Python SDK

This Claude API call, written with Anthropic's Python SDK, gives `claude-opus-5-6` web search and web fetch in configurations eligible for Zero Data Retention (ZDR).

```python
client = anthropic.Anthropic()

response = client.messages.create(
    model="claude-opus-5-6",
    max_tokens=4096,
    messages=[{"role": "user", "content": "Summarize the newest posts on example.com."}],
    tools=[
        {
            "type": "web_search_20260209",
            "name": "web_search",
            "allowed_callers": ["direct"],
            "allowed_domains": ["example.com"],
        },
        {
            "type": "web_fetch_20250910",
            "name": "web_fetch",
            "allowed_domains": ["example.com"],
        },
    ],
)
```

**`web_search_20260209` with `allowed_callers`.** Web search and web fetch versions from `_20260209` onward include dynamic filtering, which relies on internal code execution and therefore leaves them outside ZDR by default. Setting `"allowed_callers": ["direct"]` disables that filtering: Claude calls the tool itself and the code execution step is bypassed. This is how a `_20260209` or later tool is used with ZDR.

**`web_fetch_20250910` without it.** The basic fetch version is already ZDR-eligible, and the same is true of `web_search_20250305`, which could replace the first tool. Eligibility does not extend to the websites Claude visits. A publisher might keep any parameters included in a URL that Claude fetches from its site.

**`allowed_domains`.** Type these entries in ASCII. Unicode characters enable homograph attacks on domain filters: replace the first letter of `amazon.com` with a Cyrillic `а` and the result, `аmazon.com`, appears the same but names a different domain. Review existing allow and block lists for non-ASCII characters as well.